Thirty minutes is the longest pause allowed after Claude ends its turn with a slow tool call still in progress. Should a running call complete within that window, its late result is sent to Claude, and otherwise the program exits its loop. An ended turn with nothing running needs no pause and finishes the loop directly. The 30-minute figure is an application-side limit in Anthropic's example Python async tool loop for the Messages API, which itself measures no timeout.